**From reading Claude's orchestration mode example, I gather that multiagent plans must always be a set of independent strings run side by side. So iterative plans are out?**

The flat list is a simplification of the Python example, whose Workflow tool accepts subtask strings and runs them as parallel subagents. A harness built for real workloads would typically add sandboxed orchestration scripts. In that approach the model emits a short orchestration program, which can contain branching, loops and reduce steps, and your harness runs the program inside an isolated interpreter. An iterative plan becomes a loop in that program, and combining results becomes a reduce step. The deliberately small example does not include this, so it is something you add to your own harness.